A logistics company has a route-planning agent working in an Anthropic-managed container. The platform team wants to move its commands onto their own servers, and the engineering manager asks what lands on the on-call rota if they do.

In Claude Managed Agents (beta), that move means choosing a self-hosted sandbox. A program the team runs, called a worker, carries out the agent's bash and file tool calls. The team becomes the operator of the worker hosts and takes on four jobs:

- Harden the sandbox image.
- Control network egress.
- Store and rotate the environment key, which the worker authenticates with on the Claude API.
- Isolate sessions from each other.

A cloud environment leaves the team nothing to operate, so the manager should assign owners for these four jobs before switching.